**Q: Doesn't `max_tokens` apply only to the visible answer? I figured thinking on Claude Fable 5.1 was counted separately.**

No, they share one limit. Everything produced in a reply, including reasoning or drafting done beforehand, counts toward `max_tokens`. If the limit is reached before the reply is finished, the response is cut off.

This matters most for long deliverables at `xhigh` or `max` effort. At those levels Claude Fable 5.1 can think for longer and might draft much of the deliverable in its thinking before writing the reply. A `max_tokens` value based only on the expected reply length can therefore run out. Set it to leave room for the thinking and the reply together. You can also append a note to the user message stating the limit, which makes the thinking much shorter on prose and code requests.